**edit_document: an example find-and-replace tool**

`edit_document` is an example Model Context Protocol (MCP) tool for version 1 of the MCP Python SDK. It has three `str` parameters: `doc_id` selects the document, `old_str` is the text to find, and `new_str` replaces it. The description of `old_str` tells Claude that the match must be exact, including whitespace. A missing document raises `ValueError`.

```python
from mcp.server.fastmcp import FastMCP
from pydantic import Field

mcp = FastMCP("DocumentMCP", log_level="ERROR")
docs = {"plan.md": "The plan outlines the steps for the project's implementation."}

@mcp.tool(
    name="edit_document",
    description="Edit a document by replacing a string in the documents content with a new string."
)
def edit_document(
    doc_id: str = Field(description="Id of the document that will be edited"),
    old_str: str = Field(description="The text to replace. Must match exactly, including whitespace."),
    new_str: str = Field(description="The new text to insert in place of the old text.")
):
    if doc_id not in docs:
        raise ValueError(f"Doc with id {doc_id} not found")

    docs[doc_id] = docs[doc_id].replace(old_str, new_str)
```